**We plan to polish the prompt first and tidy up our ticket labels later. Does the order matter when Claude does the routing?**

Fix the labels first. Claude's ability to route support tickets is directly proportional to how well-defined your categories are, so a clear list of user intent categories is crucial. An intent category names what the customer wants, such as "Password reset" or "Order status inquiries."

While you define those categories, also consider the criteria beyond intent. Urgency, customer type, SLAs (service level agreements) or language might influence where a ticket goes and how it is prioritized. Two password reset tickets, for example, could be handled differently because they come in different languages or fall under different SLAs.